A client calls her advisor with two questions: how much of her commitment to an alternative fund is still unfunded, and how the manager of another fund has performed. Claude for Financial Advisors, from Anthropic, has two connectors (links that let Claude access a provider) for alternative investments. The iCapital connector brings a client's alternative investment holdings into Claude, where advisors can view NAV, commitments, unfunded capital, recent capital activity and performance, and connect those insights more easily to the client's broader portfolio. That covers the first question. The CAIS connector opens the CAIS alternative investment platform to advisors in Claude, so they can query fund data, review manager and fund performance, and see a client's public and private holdings together. That suits the second.